An e-learning company's curriculum team sent in a new quiz-writing add-on for its Claude-based course builder, along with one screenshot as proof that it works. The admin wants to define what real proof looks like.

The add-on is an Agent Skill, and its author should submit an evaluation suite with it: 3–5 representative queries for that Skill. The queries need to span three kinds of case:

- Should trigger: "Write five quiz questions for this lesson."
- Should not trigger: "Summarize this lesson."
- Ambiguous edge case: "How could I check that students understood this?"

The suite should run on the models the organization uses (Haiku, Sonnet, Opus), because a Skill's effectiveness varies by model. If the course builder calls both Haiku and Sonnet, passing on only one leaves the requirement unmet.